A surgeon leading a trial wonders whether she could depart from the written plan on the spot if a participant were suddenly in danger. The second example Statement of Compliance in the NIH/FDA clinical trial protocol template, bundled with Anthropic's clinical-trial-protocol skill (anthropics/healthcare), addresses this case.

Statement (2) commits the trial to International Conference on Harmonisation Good Clinical Practice (ICH GCP), the applicable US Code of Federal Regulations (CFR), and the Terms and Conditions of Award of the NIH Institute or Center that the author specifies. As Principal Investigator, she assures that no deviation from or change to the protocol happens without prior agreement from the Investigational New Drug (IND) or Investigational Device Exemption (IDE) sponsor and the funding agency, plus documented Institutional Review Board (IRB) approval.

There is one exception: "where necessary to eliminate an immediate hazard(s) to the trial participants."